**When a script must add or delete a telemetry destination**

A script that adds, changes, disables, or deletes an OpenTelemetry destination can't rely on a Claude Console API key, even an Admin API key. Since December 9, 2026, such keys are limited to viewing and testing telemetry destinations. Give the script a service account's `org:admin` token, or sign in to the `ant` CLI as an admin, and in either case make sure that `ANTHROPIC_API_KEY` is not set. Making the change by hand in the Console also works.